`analytics-ask` is the skill in Atlan's Analytics Agent plugin that answers data questions. It draws its answers from metrics and saved queries in Atlan Trident, or from a setup kept on the local machine. The skill is meant for totals, rates, trends, breakdowns and follow-ups. It is not for setup.